Comparing raw claim text is not the recommended way to check the audience of a Claude Tag identity token. On the wire, the claim is a one-element JSON array, as standard JWT (JSON Web Token) allows, and the Claude Tag documentation recommends letting the library's audience check handle it. The sample gateway in `anthropics/claude-tag-wif-gateway-sample` follows that recommendation when it verifies a token against the registered audience.